The material-contract-schedule skill belongs to the corporate-legal plugin, also called the Corporate Counsel plugin, in Anthropic's claude-for-legal GitHub repository. Its job is to build the material contracts disclosure schedule for a deal. It works from diligence findings, applies the definition of "Material Contract" written in the purchase agreement, and lays out the result in the schedule format that the agreement uses.